To see where a Claude Code session's tokens go, a TypeScript Agent SDK application can read the `/context` data at different depths. Session-wide figures are in `total_tokens`, `raw_max_tokens`, `percentage` and the optional `over_limit`, computed for the main loop's model given in `model` (not a subagent's model). Breakdown rows are in `categories`, each an `SDKContextUsageCategory`. Per-item counts are in `mcp_tools`, `memory_files`, `agents` and the optional `skills`. All of these belong to `SDKContextUsage`, exported since Agent SDK v0.3.232.

```typescript
// usage is an SDKContextUsage
console.log(usage.model, usage.percentage);
for (const row of usage.categories) console.log(row.name, row.tokens);
for (const tool of usage.mcp_tools) console.log(tool.name, tool.tokens);
```